**Actions my driver doesn't implement are sent as disabled automatically, so overriding `execute` needs no extra setup, correct?**

Not correct. Automatic disabling applies while `execute` is left alone. In the beta browser toolset of Anthropic's Python and TypeScript SDKs, once a driver class overrides `execute`, the SDK counts every member (browser action) as implemented. Claude is then offered each member that's on by default, whether or not your driver can serve it.

Turn the unsupported members off with `configs` before using the driver. For a Python subclass `TracedBrowser` that overrides `execute` and can't serve `navigate`:

```python
browser = TracedBrowser(backend, configs={"navigate": {"enabled": False}})
```

Add an entry for every default-on member that the driver lacks.